**Replaying the assistant turn when returning a tool result**

A tool result is sent to Claude along with the turns that led to it, including Claude's own response containing the call. In Python, that response is reused directly:

```python
messages = [
    {"role": "user", "content": original_request},
    {"role": "assistant", "content": response.content},
    {"role": "user", "content": [tool_result_block]},
]
```

`original_request` is the user's first message and `tool_result_block` is the `tool_result` block. The list becomes the `messages` parameter of the second `client.messages.create` call, which in Anthropic's tutorial carries the same `tools` and `tool_choice` as the first.